**My goal is shortening one particular wait in our Claude API app, but my product manager also watches a different one and doesn't want it past a certain limit. Where does that limit go, and how strictly is it judged?**

It goes into the first decision rule of your measured latency search, the staged comparison of many latency changes on an eval. That rule names the main wait you are optimizing and the percentile you read it at, and any limit on a second wait is written there with them, before the first comparison.

For strictness, the second wait's limit is held to the same test as the quality bar, so whichever test you wrote down for deciding that quality clears its bar also decides whether this limit is respected.